Calling Claude from Python through Google Cloud's Vertex AI requires components that connect to that platform, and you get them by requesting an extra when you install the Anthropic Python SDK. That extra is named `[vertex]`. Learners in the Claude Academy course "Claude with Google Cloud's Vertex AI" install it from a Jupyter notebook cell:

```bash
%pip install "anthropic[vertex]<1"
```

Here `%pip` is a notebook magic command, and `<1` restricts the SDK to releases before version 1. The restriction exists because later lessons use temperature and prefilled assistant messages, which newer releases reject.